**Getting the current session ID inside a skill**

Skills in Claude Code gained a way to access the current session ID on January 16, 2026, when version 2.1.9 was released. The mechanism was string substitution, in which a placeholder is swapped for the actual value. For a skill author who needed to refer to the running session, the placeholder to write was `${CLAUDE_SESSION_ID}`.